# Pull request description: keep essay scorers apart

**Product:** Claude Managed Agents (beta), dynamic workflows

## Problem

Our grading agent's workflow runs start several scorer agents that are meant to judge each essay independently. The threads of a run all use the session's container and files, so one scorer can open another's output unless its prompt rules that out. The prompts in the last workflow said nothing about it.

## Change

The grading agent's system prompt gains these lines:

```text
Do not open files written by another scorer.
State this to every agent word for word.
```

We apply them with `agents.update()`. The agent keeps its ID and gets a new version.

## Who receives the new version

- **New sessions with no pinned version:** these use it.
- **Sessions already created:** these stay on the version they started with.
- **Our nightly job:** it pins a version in code, so this PR changes the pin to the new version.
- **The intake agent:** it lists the grading agent in `subagents.predefined_agents`, and that entry holds its listed version. This PR updates the intake agent and sends the list again, naming the new version. Naming no version would also work. An entry in `workflows.predefined_agents` would need the same treatment.

## Verification

1. Create a new session and let one run finish.
2. Ask the agent to print the workflow it started the run with. This is a paid turn, approved by the session's owner, and the output is the agent's own copy.
3. Search the printout for "Do not open files written by another scorer" and confirm that each scorer's prompt contains it.